A data engineer is puzzled: after a download run, some tables have their original files next to them and another has none. The explanation lies in how `fetch-reference.js`, part of the fraud-detection skill in Anthropic's anthropics/healthcare repository, treats each kind of input.

A `cms-catalog` entry is a data.cms.gov DCAT entry with a clean CSV. The script resolves its URL from data.json, downloads it with curl, and loads the table with `ingestCsv()`, which has an iconv fallback. The temporary CSV is then deleted.

An entry of kind `csv`, `zip` or `mcd-coverage` with `ingest:` yields a clean-header CSV after fetch or unzip. It goes through `ingestLocalCsv()`, which runs:

```
CREATE TABLE AS SELECT * FROM read_csv(glob, …opts)
```

On this path the raw files are kept. Both routes land in the same `reference.duckdb`.